**Which embedding model the Claude sub-question recipe uses**

Two models share the work in the Claude Cookbook's LlamaIndex notebook for multi-document queries (SubQuestionQueryEngine, March 1, 2024). Claude Opus 5.5 is the LLM, while embeddings come from a Hugging Face model, `BAAI/bge-base-en-v1.5`. In Python, that model name goes to the `model_name` parameter of LlamaIndex's `HuggingFaceEmbedding` class.

```python
from llama_index.embeddings.huggingface import HuggingFaceEmbedding
from llama_index.llms.anthropic import Anthropic

llm = Anthropic(model="claude-opus-5-5")
embed_model = HuggingFaceEmbedding(model_name="BAAI/bge-base-en-v1.5")
```